The Manage plugins dialog in the Claude Code VS Code extension received a plugin options form in version 2.1.285 (September 29, 2026). Installing a plugin that has options asks for the ones that are unset, and a gear on the plugin's row changes them later. The same release made the dialog ask before removing a marketplace or turning off a plugin that the project's shared `.claude/settings.json` turns on.